**The `except` form of web_fetch `url_sources` (Claude Managed Agents)**

`except` is one of the tool-filter forms inside `url_sources`, the web_fetch setting that decides where fetchable URLs may come from. When an agent is created with `POST /v1/agents` (in beta, header `managed-agents-2026-04-01`), an `except` filter lets the results of every tool contribute URLs, apart from the tools it names. Its `tools` list takes between 1 and 128 `tool_reference` entries, and no two may share a name. The API rejects an empty list; send "all" instead when nothing should be left out.

```json
{
  "name": "web_fetch",
  "url_sources": {
    "server_tool_results": {
      "type": "except",
      "tools": [{"type": "tool_reference", "name": "web_fetch"}]
    }
  }
}
```